**My bot only joins ordinary Zoom meetings as a guest. I'm assuming I can skip the ZAK token. True?**

True, a regular meeting join does not need one, according to the bot authentication reference in the Zoom plugin of Anthropic's knowledge-work-plugins repository. A ZAK token (Zoom Access Key) proves that the bot is authenticated as a specific Zoom user, and the reference lists three scenarios that require it:

1. The meeting has "Only Authenticated Users Can Join" enabled.
2. You are starting a meeting as host while the host is not present, in which case you use the host's ZAK.
3. You are changing the bot's profile picture to match a user.

External meetings are a separate matter: the same reference says they require a ZAK or an OBF (On-Behalf-Of) token after February 23, 2026.